**Zoom error code 4700**

Code `4700` comes with HTTP 401 and means the access token lacks required scopes, the permissions configured for the app:

```json
{
  "code": 4700,
  "message": "Invalid access token, does not contain scopes."
}
```

The common-errors reference of the Zoom plugin, a partner-built plugin in Anthropic's knowledge-work-plugins repository, gives three steps. Go to the app on Zoom Marketplace, add the required scopes (for example `meeting:write:admin`), and request a new access token with the updated scopes.